Claude Tag's Agent Proxy is the network layer that evaluates requests such as a `curl` to `status.example.com` run by Claude in a support channel. It checks domain entries, a Bundle's host rules: a matching allow entry passes the request and a matching block entry refuses it. With no matching entry or credential, it applies the network access setting of the channel's environment, Claude's sandbox. One exception applies: if an entry names the host but allows only some methods (the default) or paths, unmatched requests to that host are refused. Entries are managed through the beta Claude Tag API, for Claude Enterprise organizations only.